Bash is a client tool on Claude Platform that gives Claude a persistent bash shell for executing commands. Anthropic publishes the tool's schema and trains Claude on it, so the developer has no schema to write. The shell, however, isn't hosted by Anthropic: the developer's application runs it. That placement is what makes bash a client tool, a category of built-in tools that run where the developer's code runs.